**Threat model: how a script or an outsider gets past a human check**

This model covers Claude Managed Agents sessions (beta, header `managed-agents-2026-04-01`) that use async tools, where tool calls come from scripts that the agent runs. One premise drives the first three rows: whatever credential a script's calls can use, the script can act with.

| Threat | What makes it possible | Response |
|---|---|---|
| A script confirms its own call | Its calls can use a Developer API key or a Claude API access token | Do not give the agent either one |
| A script confirms its own call on self-hosted infrastructure | Its calls can use the worker's AWS or Google Cloud credentials | Run tool calls where those credentials and the cloud metadata server are unreachable |
| A script supplies a custom tool's result | In any environment, a call can use a credential that the API accepts for `user.custom_tool_result`; in a self-hosted sandbox, any code that can use the worker's credential can do it as well | Never count the result as proof of approval |
| An attacker redirects the agent | A ticket, email or fetched page that the attacker influences comes back in a tool result, and a script hands it to the agent | Treat tool output as untrusted |
| Relayed text is taken as your instruction | Your application forwards outside text in a `user.message` event | Say where the text came from |

The fourth row is called indirect prompt injection. Open calls add a variant: while a call is open, the agent might take outside text to be that call's result.

Risk remains in the fifth row after the response is applied. A label on relayed text reduces the danger, but the `auto` permission policy can still treat the text as an instruction from you.